Some teams want Claude to report on their monitoring tools in one chosen Slack channel. Others want Claude inside their incident channels, investigating with responders even when nobody has tagged it. Claude Tag on-call (Team and Enterprise plans) has a setup option for each need, and they can be combined. The monitoring option is named **Watch your alerts**, and the option for investigating in the picked incident channels is named **Join incident channels**.